The `user.interrupt` event in Claude Managed Agents (beta) ends no dynamic workflow run, that is, no execution of a workflow that the agent started for work with many pieces. Aimed at the primary thread, or sent without `session_thread_id`, it stops only the agent's turn. The other events a client can send share the limit: none of them ends a run. Stopping is the agent's job, so the client sends a `user.message` asking it to stop its runs. Each run stopped this way ends with `result.type: "stopped"`.